After launching Claude Code on Monday, Ravi notices that none of his plugin's automatic checks seem to fire. He edited the configuration on Friday and suspects he broke something, but he doesn't know where to look.

The hook-development skill in the plugin-dev plugin explains that Claude Code validates hooks, the event-triggered scripts and prompts, when it starts. Each kind of mistake shows up differently. Invalid JSON in hooks.json causes a loading failure. Missing scripts cause warnings. Syntax errors are reported in debug mode, which is enabled by running `claude --debug`.

To see what actually made it into the session, Ravi can run the `/hooks` command, which lets him review the hooks loaded in the current session. If his hooks are absent there, a JSON error from Friday's edit to hooks.json is one cause to check.